**Q: I assumed every tool in Taktile's Claude connector was either an agent tool or a case tool. Nothing for quotas or auditing, then?**

That assumption misses three tools. Besides the `agents__` and `case_management__` groups, the Taktile connector's Claude marketplace listing shows tools under two further prefixes, `ai__` and `audit__`:

```
ai__get_quotas
ai__list_models
audit__list_events
```

Quotas appear in `ai__get_quotas`, and the audit area has `audit__list_events`. Be careful with `ai__list_models`, because the connector also lists a separate tool called `agents__list_models`. The two share the action name `list_models` but belong to different areas, which the prefix before the double underscore identifies.